**Q: Quick one: calm weather, zero alerts for a state. Does the Rust MCP weather server's `get_alerts` tool report an error?**

No, an empty result counts as a success. In the Model Context Protocol weather example built with the Rust `rmcp` crate, a state without active alerts produces an empty array as the tool's structured content, meaning the JSON returned next to the text. The tool collects the API's results into a `Vec<Alert>`, which simply ends up with no elements, and the accompanying text reads "No active alerts for this state." The error result, "Unable to fetch alerts for {state}.", is used when the request to the National Weather Service fails. Returning a top-level array as structured content is first allowed in MCP revision 2026-07-28.